**Q: I thought MCP tools stayed unregistered in Spring AI unless I turned on a toolcallback flag. Is it off out of the box?**

It is on by default. In a Java application that uses Spring AI's Model Context Protocol (MCP) client starter, this property controls the tool callback mechanism:

```properties
spring.ai.mcp.client.toolcallback.enabled=true
```

When the mechanism is enabled, all MCP tools are automatically registered as Spring AI tools. The Brave Search chatbot example sets `toolcallback.enabled: true` under `spring.ai.mcp.client` in its `application.yml`, but that line only restates the default value. Leaving the property out keeps tool callbacks enabled.